Every deployment at a language-tutoring startup runs from Kubernetes, and its platform engineer dislikes any step where a person pastes a secret. She wants the connection between Claude agents and the private lesson-history MCP server to obtain its own credentials.

MCP tunnels on Claude Platform (research preview, access on request) offer programmatic access, the recommended way for the tunnel stack in your network to authenticate to the Tunnels API. It is built on Workload Identity Federation and is set up during tunnel creation. The stack mints short-lived API tokens from your identity provider, fetches the tunnel token, and generates and registers a CA certificate automatically.

Three things must be in place:

1. Permission to manage federation rules.
2. A registered OIDC issuer, which for her is the Kubernetes cluster.
3. A federation rule with the `workspace:manage_tunnels` scope.

The alternative is the manual flow, where she would handle the token and certificates herself.